**Q: Claude Code won't launch and the error names our managed settings file. Our MDM policy is valid, so why does the broken file matter?**

A valid policy from another admin source doesn't rescue you here. If a managed settings file, drop-in file, MDM plist or HKLM registry value is present but can't be parsed as a JSON object, Claude Code refuses to start and prints an error naming that source. The triggers are:

- Managed settings or drop-in file: invalid JSON, or a top level that isn't an object
- MDM plist: macOS's `plutil` reports it malformed, or its converted content isn't a JSON object
- HKLM registry: the `Settings` value isn't a string, is empty, or doesn't hold a JSON object